Radio stations bought jingle lyrics from a small generator built on the Messages API. Its requests had never specified any sampling settings. Reviewing what might have shifted in late May 2025, the developer wanted to rerun a batch under the earlier defaults for comparison.

One default had moved. On May 22, 2025, Anthropic changed the default value of `top_p`, the nucleus sampling parameter in the Messages API, from 0.999 to 0.99. The change applied to all models, and its stated aims were to increase answer quality and decrease tool errors. Requests that omitted `top_p`, like the jingle generator's, picked up 0.99 with no code change.

Reverting meant setting the old value explicitly in the request:

```json
"top_p": 0.999
```

With that line in one batch and absent from another, the developer could compare lyrics under the old default of 0.999 and the new default of 0.99.